**Q: The Messages API is stateless, so I have to resend the whole history on every turn, right?**

Not with a Thread. The Claude API's beta Messages API (`POST /v1/messages`) has a `thread` parameter for server-held conversation state. On the first request, ask the server to hold the conversation's state under the response's `id`:

```json
{"thread": {"type": "create"}}
```

For the next turn, resume from that response by passing its `id` as `previous_message_id`, and send only the new turn's messages:

```json
{
  "thread": {
    "type": "continue",
    "previous_message_id": "<id of previous response>"
  },
  "messages": [{"role": "user", "content": "And the next step?"}]
}
```

The response shape is unchanged. Since `thread` is optional, stateless multi-turn conversations remain available.